# How to fail a CI job when Claude Code is missing a plugin or MCP server

The exit code of `claude -p`, Claude Code's non-interactive mode, won't reveal a skipped MCP server. At startup Claude Code validates every `--mcp-config` entry and skips those that fail, such as a `url` entry that lacks a `type`. The run carries on and exits cleanly. To catch this, inspect `system/init`, the `stream-json` event that reports the session's model, tools, MCP servers and loaded plugins.

**1. Save the stream.**

```bash
claude -p "What does the auth module do?" \
  --mcp-config "$MCP_CONFIG" --plugin-dir ./plugins/lint \
  --output-format stream-json --verbose --include-partial-messages > run.jsonl
```

**2. Know the four fields.**

| Field | Contents | Entry keys |
| - | - | - |
| `plugins` | plugins that loaded successfully | `name`, `path` |
| `plugin_errors` | plugin load-time errors | `plugin`, `type`, `message` |
| `mcp_servers` | the session's MCP servers | `name`, `status` |
| `mcp_server_errors` | `--mcp-config` entries skipped by validation | `name`, `type`, `message` |

`plugin_errors` covers unsatisfied dependency versions as well as `--plugin-dir` failures like a missing path or an invalid archive. A server listed in `mcp_server_errors` does not appear in `mcp_servers`.

**3. Gate on the error arrays.** Both error keys are left out of the event when nothing went wrong, so default them to empty arrays. Select the event by its type and subtype, because startup events can precede it in the stream.

```bash
errors=$(jq -r 'select(.type == "system" and .subtype == "init")
  | ((.plugin_errors // []) + (.mcp_server_errors // [])) | .[].message' run.jsonl)

if [ -n "$errors" ]; then
  echo "$errors" >&2
  exit 1
fi
```